**Q: If the goal in a /math-proof:siege run turns out to be really hard, can the judge just fall back to something easier and prove that instead?**

No, with one exception. In `/math-proof:siege`, the multi-agent skill of the math-proof plugin in Anthropic's claude-plugins-official repository, a judge sub-agent plans each round and tracks one headline claim, the goal. Its plan brief says not to swap that goal for a weaker one because it is proving hard. The exception is coming back to a goal already proved earlier in the run, after raising it to something stronger did not work out. Otherwise, partial progress toward an unreached goal is handed to the proof-writing steps, which present it as it stands.